One Google Cloud Storage bucket connected cleanly to the first Claude workspace of an astronomy-education site. Months later, a developer about to connect it to another workspace wonders whether it's safe to swap the bucket's default encryption key beforehand, since the bucket has already been accepted once.

It isn't. With customer-owned storage for Enterprise Frontier Safeguards (beta), the key comparison on Google Cloud Storage happens each time the bucket is attached to a workspace. Anthropic looks at the current default key and requires it to be the key the bucket had when it was activated. A mismatch makes the attach request fail with a 400 error.

The default key comes from the setup file, so leave it as that file set it. If the site does want a different key, it should contact its Anthropic account team.